A product manager at a coworking-space booking service opens the agent server's web page to see the desk-allocation run that a nightly script started. The run isn't listed, even though the script logged a session ID.

The explanation lies in how it was created. On a self-hosted Claude Managed Agents server, a session started with the server API key, which is the credential the script holds in `ANTHROPIC_API_KEY`, shows up in the browser console for administrators only. An administrator watches it by opening the console, selecting **Sessions**, and then selecting that session.

A terminal offers another view. Where `ANTHROPIC_BASE_URL` and `ANTHROPIC_API_KEY` are set for the server, passing the `sesn_` ID to the `ant` CLI command `ant beta:sessions connect` follows the session there.